**Q: I want to log every shell command my agent runs with the TypeScript Agent SDK. What does the tool's input look like?**

Shell commands go through the built-in `Bash` tool, which executes Bash commands with an optional timeout and optional background execution. Its input type is `BashInput`, exported from `@anthropic-ai/claude-agent-sdk/sdk-tools`:

```typescript
type BashInput = {
  command: string;
  timeout?: number;
  description?: string;
  run_in_background?: boolean;
  dangerouslyDisableSandbox?: boolean;
};
```

The one required field is `command`, so your logger can always count on it. The other four may be absent, and your code should handle that. Read `timeout` as milliseconds, so `30000` means 30 seconds. The `run_in_background` and `dangerouslyDisableSandbox` fields are booleans, and `description` is a string.